**Q: I'm new to this. We already write some per-user settings for the Claude Office add-in as Entra extension attributes. Can I put our allow/deny rules there too?**

No. Those rules are the `access_policies` value, and it belongs in the add-in's manifest or in the bootstrap configuration. Two things rule out extension attributes. First, Anthropic's Entra app carries eight keys as extension attrs, and `access_policies` is not one of them. Second, an attr has a 256-character cap, and an array with more than one statement soon outgrows it anyway. In the claude-for-msft-365-install plugin, pass the array to `/claude-for-msft-365-install:manifest` as the `access_policies` key, or place it in the bootstrap configuration if you use per-user bootstrap.